A Claude Code plugin author who wants hooks to report to outside systems, or to enforce security rules, can start from six worked Bash examples. Three send information outward: a message to Slack, a row to a database and a counter to a metrics system. Three protect the session by limiting the rate of commands, keeping an audit log and detecting secrets in content. All six appear in `references/advanced.md`, the advanced reference of the hook-development skill in the plugin-dev plugin, published in `anthropics/claude-plugins-official`.